A small boat-repair yard runs its parts-ordering agents on a single Docker Compose host. The session-review page is missing from the console, and the startup log contains `the database has not applied`.

That line means the migration behind risk detection has to run again on this self-hosted Managed Agents server. On Docker Compose, two commands do it, in this order:

```bash
docker compose up -d
docker compose restart cma-server
```

Check the terminal before typing the first one. Run `docker compose up` only where no `ANTHROPIC_`, `CMA_`, `SSL_CERT_`, or proxy variables are set. Also use the same `COMPOSE_FILE` value or `-f` options that started the stack, so if the yard's stack was launched with extra `-f` files, those options belong on these commands too.